**Q: Claude Code OpenTelemetry metrics: any way to break them down by how the session was launched? I don't see such an attribute.**

The attribute is `app.entrypoint`, and you don't see it because it is opt-in. Claude Code 2.1.152 (May 27, 2026) added the session entrypoint as an OpenTelemetry metric attribute under that name. Turn it on with an environment variable:

```bash
export OTEL_METRICS_INCLUDE_ENTRYPOINT=true
```

With `OTEL_METRICS_INCLUDE_ENTRYPOINT=true` set, the metrics carry `app.entrypoint`, and you can group or filter on it. Also confirm with `claude --version` that the machines reporting metrics run 2.1.152 or a later version.